Platform coverage for search results, the Claude feature that cites developer content supplied in `search_result` blocks, is marked stable everywhere it is offered: the Claude API, Amazon Bedrock, Amazon Bedrock (bedrock-runtime), Claude Platform on AWS, Claude Models on Google Cloud in both Anthropic managed and Google managed forms, and Microsoft Foundry. The feature is eligible for zero data retention (ZDR), although restrictions apply to Covered Models.